Fourteen signed agreements arrived this week, and a junior accountant named Hana has been uploading them to Claude one by one, copying each answer into her spreadsheet before starting the next. She is on the fifth and it is already midafternoon.

In Claude Cowork she can hand over the whole batch. She puts all the executed contract PDFs in one working folder with her revenue recognition (rev-rec) intake template and policy memo, points Claude at it, and words the request to cover everything: extract the ASC 606 fields "from every executed contract into the rev-rec intake sheet." That phrasing has Claude work the whole batch in one pass. The intake sheet then covers the week's contracts, not a single PDF at a time, and Claude writes it back to the folder together with the exception list.